Skills in Claude Managed Agents (beta) are reusable, filesystem-based resources that give an agent domain-specific expertise. A skill carries workflows, context, and best practices, and with it a general-purpose agent becomes a specialist. The agent draws on a skill automatically whenever that skill is relevant to the task at hand. Every type of skill behaves this way, whether it is pre-built by Anthropic or custom-authored.